**Timeline: what happens when in a Claude Managed Agents session**

Consider a team whose agent maintains a software project hosted on GitHub. Several Claude Managed Agents features come into play at different moments, and placing them in order shows when each piece has to be ready.

**Before any session.** The team creates the agent once with `POST /v1/agents` and stores its ID. An agent is the persisted configuration, and a session is one run that references it. The team decides against uploading its skills, because Claude Managed Agents can also load skills from the codebase in a GitHub repository. The skills are committed with the rest of the code.

**At session start.** The application calls `POST /v1/sessions`. This is the moment of skill discovery for the repository: Claude Managed Agents looks in `.claude/skills` at the repository's root. The team checks that the directory is at the top level and holds the skills that the task needs.

**In the middle of a turn.** The session reaches a hard refactoring decision. Because the `multiagent` configuration includes `advisor: {type: "enabled", model}`, the session has an advisor available and can consult it at this point, with the turn still in progress.

**While a large job is under way.** If the agent also uses dynamic workflows, the feature for running many agents in phases, it may start a workflow run. The application follows the session through its event stream, `GET /v1/sessions/{id}/events/stream`, and recognizes the events about the run by names of the form `workflow_run.*`.